Complexity can still be ranked when neither `scc` nor `cloc` is installed, by counting decision keywords: `if`, `for`, `while`, `case` and `catch` in C-family code, and `IF`, `EVALUATE` and `PERFORM` in COBOL, with sizes taken from `find` + `wc -l` by extension. When only `scc` is missing, `cloc` supplies the counts and the COCOMO index is computed by hand. That chain of fallbacks is how the code-modernization plugin's `modernize-assess` command for Claude Code completes its inventory, and Claude names the tool it ended up using.